Marta writes the internal wiki for an engineering department, and her draft said that a gateway hosted on the company's own servers keeps everything about coding sessions inside the building. For the self-hosted Agent Proxy for Claude Code, that sentence is wrong. The proxy, in beta as of December 18, 2026, does run in the organization's own network, but some session data still reaches Anthropic. That data includes request details that can contain cookies or API keys. The proxy checks each request with Anthropic's servers before adding credentials to allowed ones, and it sends session data to Anthropic as well. Marta rewrites her wiki entry to say that the program is hosted locally while some data leaves the network, and she points readers to Anthropic's description of what the proxy sends.